The Baton plugin, which gives long-running work a persistent memory, runs in Claude Code. Its marketplace listing names three places: the terminal, the IDE and the Code tab of the desktop app. A claude.ai chat is different. Baton relies on hooks, which are steps that run at set moments such as the start of a session, and in a claude.ai chat those hooks do not load.